# Worked example: explaining three notification turns in a TypeScript Agent SDK log

An application logs the `origin` of each user message that no person typed. All three entries below have `kind: "task-notification"`.

**Entry 1**

```typescript
{ kind: "task-notification", subkind: "scheduled-trigger", fireReason: "manual" }
```

`fireReason` (TypeScript Agent SDK v0.3.280 or later) tells why a `scheduled-trigger` notification fired. Its tokens are short and lowercase, for example `scheduled`, `manual`, `retry`, `catch_up` and `api`. The value comes from Anthropic servers on a cloud scheduled task's delivery, or from the application when it declares a scheduled run. The logger has to allow for a missing field, which means that neither sent one.

**Entry 2**

```typescript
{ kind: "task-notification", subkind: "external-event" }
```

This subkind, which requires Claude Code v2.1.330 or later, reports something that happened outside the session, and the notification can quote a third party. A filter on `external-event` can miss pull request updates, because PR activity may come with this value or with no `subkind` at all.

**Entry 3**

```typescript
{ kind: "task-notification", runId: firstRunId }
```

A background subagent finished, Claude resumed it, and the second run started under the same `task_id`. Every run has its own `run_id`, and when a run's notification reaches the session as a user message, `runId` on the origin holds that value. In this log the notification from the first run arrived after the second run had begun, and it still carried the first run's ID, shown as `firstRunId`. A match on `task_id` can't separate the two runs, so the application compares `runId` and files the turn under the first run. This behavior requires TypeScript Agent SDK v0.3.292 or later.